**Q: My understanding is that regular tool calling on the Claude API gives one tool call per response, and you need Programmatic Tool Calling for more. Right?**

No. With traditional tool calling, Claude can place several `tool_use` blocks (requests to run a tool) in one response. In the baseline run of the Claude Cookbook's Programmatic Tool Calling tutorial (November 24, 2025), which did not use that feature, `claude-sonnet-4-6` returned nine content blocks: one text block, then eight `get_expenses` calls. Your loop should therefore handle every block. The tutorial's Python agent, which calls `client.beta.messages.create` with `betas=["advanced-tool-use-2025-11-20"]`, iterates like this:

```python
from anthropic.types import ToolUseBlock
from anthropic.types.beta import BetaToolUseBlock

for block in response.content:
    if isinstance(block, (BetaToolUseBlock, ToolUseBlock)):
        result = tool_functions[block.name](**block.input)
```

Here `tool_functions` maps tool names to Python functions.